Before every holiday, the owner of a small plumbing company edits the "press 1 for emergencies" menu that callers hear, and her nephew has offered to automate the change through the Zoom Phone API. That menu is an IVR (interactive voice response) belonging to an auto receptionist. The partner-built Zoom plugin in the anthropics/knowledge-work-plugins repository lists two IVR endpoints in its reference of granular OAuth scopes, the permission strings that match each endpoint.

To get an auto receptionist IVR, the app needs either of these:

```
phone:read:auto_receptionist_ivr:admin
phone:read:auto_receptionist_ivr:master
```

To update an auto receptionist IVR, it needs either of these:

```
phone:update:auto_receptionist_ivr:admin
phone:update:auto_receptionist_ivr:master
```

The resource name `auto_receptionist_ivr` is the same in both, and the action is `update`, not `write`, for changes. Since the nephew's script reads the current menu and then changes it, it needs one read scope and one update scope.